**Q: There's a folder in our Google Cloud bucket whose name is our Anthropic organization ID. Am I allowed to reorganize it or drop files in there?**

Treat that folder as off limits, with one exception. In a customer-owned storage bucket for Enterprise Frontier Safeguards (beta), the feature that keeps a workspace's Sealed Safety Data in your own cloud account, don't change, move, or delete the objects in the folder named after your Anthropic organization ID. Don't add objects of your own to it either.

The exception covers your team's response files. Those belong under `review-responses/` inside that same folder. Anything else you want to store should stay out of the organization ID folder.